A marketing coordinator at a furniture retailer keeps the company's seasonal catalogs as online flipbooks and would like to handle them from a chat with Claude. The Flipsnack connector, listed in the Claude marketplace, is built for this kind of work. A connector links Claude to an outside service, and this one lets a user find, create, update, share, embed and get analytics for the flipbook collections in their Flipsnack account.

Before adding it, she checks one condition. The connector requires admin access to a Flipsnack workspace on a paid plan. Both parts apply: she must be an admin of the workspace, and the workspace must be on a paid plan. Her company pays for Flipsnack and she administers its workspace, so she meets the requirement and can use the listing's "Add to Claude" link.